**If a claim named in my Anthropic federation rule isn't in the token at all, is that condition skipped? Our tenant still emits v1.0 Entra tokens.**

It is not skipped. Under Workload Identity Federation for the Claude API, a rule that matches on a claim the token lacks never passes, so the exchange is denied.

Your token version matters here because the client ID lives under a different name in each. Microsoft Entra v2.0 tokens carry it in `azp`, while v1.0 tokens carry it in `appid`. A rule written against `azp` therefore fails for v1.0 tokens even when the ID value is correct. Decode a token, read `ver`, and write the rule using only claim names that appear in it. This mismatch surfaces as the opaque `401` `authentication_error` response.